**Reading a session's condition in the MCP Inspector web client**

If a stdio server process exits or crashes, its session (the connection the backend holds) has lost its transport, and the Active Sessions list of the MCP Inspector web client marks it Closed. A session with no tab connected accumulates events in a queue until a tab reattaches or the backend closes it; its label is Detached. One with a tab connected at the moment reads Attached. The session belonging to the tab being viewed carries that label too, together with This tab.